At a bike rental company, Claude books reservations by calling a custom tool, and now and then the call arrives with a missing date or a field the backend does not expect. The developer has wrapped every call in a retry loop, and the app runs on both Google Cloud Vertex AI and Microsoft Foundry.

Strict tool use addresses the shape of tool calls, and structured outputs does the same for responses. Both are generally available on the first-party Claude API, Claude Platform on AWS, Amazon Bedrock, Vertex AI and Foundry, so the company can adopt them in both deployments.

One exception depends on the model and the organization together. Structured outputs and strict tool use are not available for Claude Fable or Claude Mythos models in a CMEK organization. If the company's organization is a CMEK one, it should not plan on either feature with those model families.